Priya asked Claude to rename a config option across a dozen files, and she wants to see exactly what was touched before opening a pull request. Until now she has been running `git diff` in a separate window and scrolling.

The diff view in the Code tab of the Claude Desktop app covers this. It shows Claude's modifications file by file. In the session details panel, the set of cards beside the chat, Priya finds the **Changes** card and clicks the line counts, which look like `+12 -1`. Selecting **Changes** opens the same view.

One caution applies if her session runs in the cloud. A cloud session's diff against the base branch can leave out changes that haven't been pushed yet, so the view may not show everything Claude edited.